**Q: SAP shop. What does Claude for Manufacturing expect for S/4HANA versus our older ECC install?**

Neither is a supported connector, so both go through the plugin's `custom-connector` skill. Its known-systems registry, which assigns tiers on the skill's access ladder, puts SAP S/4HANA at Tier 3, reached through OData services or BTP. It notes that there is no official MCP for business data and that API access may need a license tier. On-prem SAP ECC, the older estate, is rated Tier 3 or 4, using RFC/BAPI or a read-only database view. For ECC the registry warns: "Expect a project, not an afternoon."